**Q: My bot isn't the host of the meetings it joins. Does that rule out raw recording with the Zoom Windows Meeting SDK?**

It does not. Raw Recording, the method that accesses raw video and audio through local recording permission, has one fixed requirement and one flexible one. The meeting must have local recording enabled. Beyond that, the SDK user needs to satisfy just one of three conditions: be the meeting host or co-host, have been granted local recording permission by the host, or have joined with an OAuth app privilege token. A non-host bot can therefore qualify through the second or third route. These requirements come from the Windows raw video capture guide in the Zoom plugin of Anthropic's knowledge-work-plugins repository.